Genealogy hobbyists upload a family name, and a startup's agent digs through archive websites for them. The developer has a strong planning agent and a cheap reading agent, and needs the exact setting that joins them.

On Claude Managed Agents (beta), that setting is the `multiagent` argument of the lead's `client.beta.agents.create` call in the Python SDK. With `worker` as the cheap agent created earlier, the value has a type and two enabled blocks:

```python
multiagent={"type": "multiagent_20261001",
            "subagents": {"type": "enabled", "predefined_agents": [worker.id, {"type": "self"}],
                          "inline_agents": {"type": "disabled"}},
            "workflows": {"type": "enabled", "predefined_agents": [worker.id],
                          "inline_agents": {"type": "disabled"}}}
```

The `subagents` block covers delegation to threads, each with a fresh context window, and lists the worker and a copy of the lead. The `workflows` block covers workflow runs, which handle work with many pieces, and lists the worker alone. The lead's `system` prompt should also say when to start a run.